**The two cases in the Zoom plugin's breakout-room error handler**

The example handler in the Zoom plugin's breakout-rooms reference (anthropics/knowledge-work-plugins) interprets two Zoom Web SDK errors. A `createBreakoutRoom` error whose `errorMessage` contains "not support" is read as breakout rooms not being enabled for the meeting. An `assignUserToBreakoutRoom` error whose `errorMessage` contains "not host" is read as a permission limit, since only the host or co-host can assign participants.

```javascript
switch (error.method) {
  case 'createBreakoutRoom':
    if (error.errorMessage.includes('not support')) {
      alert('Breakout rooms not enabled for this meeting');
    }
    break;
  case 'assignUserToBreakoutRoom':
    if (error.errorMessage.includes('not host')) {
      alert('Only host/co-host can assign participants');
    }
    break;
}
```